# Checklist: work that runs with nobody typing in third-party Claude Desktop

Claude Desktop v4.16336.0 (2026-11-03) changed three things that matter when Claude works unattended in a third-party (3P) deployment. Go through these items before relying on such work.

**Monitor tool**

- [ ] Know where it appears: the release added Monitor to Code sessions where Bash is available.
- [ ] Expect turns that no person started. Monitor watches a command, and every new batch of that command's output begins a turn.
- [ ] If the organization does not want this, list `Monitor` in `disabledBuiltinTools`.

**Auto mode rules**

- [ ] Open Claude Code's `managed-settings.json` and look for `"$defaults"` in each `autoMode` list. The changed handling covers local Code sessions and Cowork tasks.
- [ ] For `allow`, remember that a list lacking `"$defaults"` takes the place of the built-in exceptions.
- [ ] For `soft_deny` and `environment`, a list lacking `"$defaults"` adds to the built-in rules and leaves them in force.
- [ ] Plan for the outcome: Auto mode may ask or block more than it did.

**Recurring scheduled tasks**

- [ ] Allow for a longer retry window. If the inference provider is unreachable, a recurring task keeps retrying for up to about three and a half hours. The earlier limit was about one hour.
- [ ] Watch for Claude's notifications, which report the first failure and the final outcome.
- [ ] Respond when Claude reports that tasks are waiting for you to sign in again.